**Field glossary: the remote session object in the Compliance API**

For Claude Enterprise organizations, `GET /v1/compliance/apps/sessions/remote` responds with a `data` array of sessions and a `next_page` token. Each session has twelve fields: `id`, `organization_uuid`, `user`, `agent_id`, `started_by_user`, `status`, `created_at`, `updated_at`, `product_surface`, `claude_project_id`, `scheduled_task_id`, and `tags`. A session ID looks like `cse_01WpQrStUvXyZaBcDeFgHjK6`. The four fields below have rules that their names do not reveal.

**`status`** takes one of five values: `pending`, `active`, `paused`, `archived`, or `failed`. There is no deleted status, because deleted sessions are never returned. A `pending` session is being provisioned and has no transcript, so `GET /v1/compliance/apps/sessions/remote/{session_id}/messages` returns 404 for it until provisioning completes.

**`product_surface`** is a string or `null`, and it names the product that created the session. The value `cowork_remote` covers Cowork in the cloud, including sessions begun on claude.ai web or mobile and cloud runs of Cowork scheduled tasks. The value `claude_tag` covers Claude Tag sessions started in Slack, and `claude_projects` covers the new projects experience.

**`claude_project_id`** identifies the claude.ai project that holds the session. Its prefix is `claude_proj_`, or `chan_` in the new projects experience. A `null` value has two possible causes: the session is outside any project, or it remains after its project in the new projects experience was deleted.

**`scheduled_task_id`** has the prefix `trig_` and identifies the scheduled task whose run started the session, although that task might be gone. A `null` value means only that no task is recorded, and a task may still have started or run in the session. Runs that continue an existing session do not alter the field. The list cannot be filtered on it, and the task's name and schedule appear in no session field.